# Test plan: rejected requests on an MCP 2026-07-28 server

These tests check how a server on the Model Context Protocol (MCP) specification version 2026-07-28 rejects bad input outside of tool calls. Most expect `InvalidParamsError`, JSON-RPC code `-32602`, which MCP returns when request parameters fail validation. The messages shown are examples, so the tests assert on `code`.

**Prompts**

- Ask for a prompt name that does not exist. Expect `-32602`, for example:

```json
{ "code": -32602, "message": "Unknown prompt: invalid_prompt_name" }
```

- Ask for a known prompt and omit a required argument. Expect `-32602`.

**Pagination**

A cursor is an opaque token that marks the current pagination position. Send an invalid cursor in one test and an expired cursor in another. Both expect `-32602`, for example:

```json
{ "code": -32602, "message": "Invalid cursor" }
```

**Deprecated features**

Logging and sampling are deprecated, and `-32602` still describes their validation failures. For logging, the trigger is an invalid log level. For sampling, there are two triggers: a missing tool result, and tool results mixed with other content. Include these cases where the implementation still supports the feature.

**HTTP headers**

Send an `Mcp-Name` header of `foo` while the corresponding body value is `bar`. This one is a `HeaderMismatchError` with code `-32020`, delivered with status `400 Bad Request`:

```json
{
  "jsonrpc": "2.0",
  "id": 1,
  "error": {
    "code": -32020,
    "message": "Header mismatch: Mcp-Name header value 'foo' does not match body value 'bar'"
  }
}
```

Assert that `jsonrpc` is `"2.0"` and that `error.code` is `-32020`. The `id` member is optional in this error response type, so a schema check should accept its absence.